**Briefing: What Customers Report About Claude Platform on AWS**

Claude Platform on AWS is one of Anthropic's Claude API options on Amazon Web Services. It integrates natively with AWS for IAM (Identity and Access Management) and for auditing. AWS bills for it on a single AWS invoice, and the spending counts against the customer's AWS commitment. Three customers quoted on Anthropic's Claude on AWS page described their experience with it.

*Access control and performance.* Tomas Oliva, AI Platform Engineer, said the service gave OpenRouter and its users direct access to the latest features of the native Claude API. He said OpenRouter controls access "through the same AWS IAM credentials we use for other AWS services," and that the service had delivered consistent performance on uptime, latency, and throughput.

*Fit with an existing operating model.* Jonathan Echavarria, a Principal Research Scientist, said Claude Platform on AWS helped simplify how his organization accessed Claude and improved the experience for key users such as its Claude Code engineers. In his account, it gave a practical path to integrate further frontier AI capabilities into cybersecurity and engineering workflows while the organization stayed within its existing cloud operating model.

*Feature parity and support.* Avinash Vishwakarma, a Chief Architect, said the service gives his company "the canonical Anthropic API with AWS as the access layer," which brings full feature parity and day-one access to new model capabilities. He added that support "felt like one team across both companies, not two separate relationships."